**Briefing: Salesforce in Claude enters beta**

**What happened.** On September 15, 2026, Anthropic posted an entry in the Claude changelog announcing that Salesforce in Claude was available in beta. The entry was filed under the Claude product, the Plugins feature, and the Sales department.

**What it is.** Salesforce in Claude is a plugin built with Salesforce. It brings three kinds of sales data into Claude: a seller's accounts, their opportunities, and their pipeline. That data comes in under the permissions the seller already holds in Salesforce.

**What it covers.** The plugin has 37 skills aimed at a seller's daily work. The changelog entry names five areas:

- account research
- call prep
- deal reviews
- pipeline dashboards
- CRM updates, meaning changes to records in the customer relationship management system

**Who can get it.** Two conditions apply together. The beta is offered on all paid Claude plans, so no single paid tier is required. It is also limited to organizations that Salesforce approves through its beta sign-up. An organization on a paid plan that Salesforce has not approved does not qualify, and the approval decision belongs to Salesforce.

**Status.** As of the September 15, 2026 announcement, the plugin was a beta release.